Findings from brand documents, transcripts and discovery reports end up in a single guideline document rather than in separate outputs. Three key parts of it are the Tone-by-Context Matrix, Voice Constants vs. Tone Flexes, and the "We Are / We Are Not" table. The layout comes from `references/guideline-template.md`, the template followed by the guideline-generation skill in the Brand Voice plugin, which Tribe AI built for Claude Cowork.